**Q: I run a small company site, and I honestly have no idea whether AI assistants can even see it, let alone mention us. Is there something for Claude that would tell me?**

Atlan's plugin "AEO Skills: AI Visibility Audit and Reports", in the Claude marketplace, is built for that question. It runs an AEO (answer engine optimization) audit of your own website against five AI answer services: ChatGPT, Claude, Perplexity, Gemini and Google AI Overviews. According to its listing, the audit shows you three things. The first is whether those services can reach and read your pages. The second is whether they cite your site or name your brand. The third is what to improve for your readers.